`messages.create` on the beta Python client `AnthropicAWS` takes a model ID, a token limit and a list of messages, and sends them to Claude Platform on AWS.

```python
from anthropic import AnthropicAWS

client = AnthropicAWS()

message = client.messages.create(
    model="claude-opus-5-6",
    max_tokens=1024,
    messages=[{"role": "user", "content": "Hello!"}],
)
```

This example calls Claude Opus 5.6. An organization with a Zero Data Retention (ZDR) arrangement should check that the arrangement applies to that model before running it.